A junior analyst receives a broker's spreadsheet in which every number is typed in as a fixed value, so changing one assumption updates nothing. He also has a new quarterly filing to fold into his own model of the company. Anthropic's guide "The AI investment firm" lists both jobs among the things analysts can ask Claude to do in Excel. Claude can rebuild a broker's hard-coded sheet as live formulas, roll a coverage model forward from the 10-Q (the quarterly filing), or add a sensitivity tab, which shows how results move when assumptions change. According to the guide, Claude edits the workbooks directly and cites the cells behind each answer, so the analyst can see which cells a given figure came from.